# Comparison: `ant` CLI, Anthropic SDK or another client for a single-tenant job

A single-tenant job calls Claude with one customer's OAuth access token, issued through Linked billing. The feature is part of Claude Platform OAuth, a Beta Service that might not suit production use. The three kinds of client differ when `ANTHROPIC_API_KEY` is present in the same process as the token.

| Client | How it gets the token | What it sends when the key is also set |
|---|---|---|
| `ant` CLI | `ANTHROPIC_AUTH_TOKEN` | The key, replacing the token |
| Anthropic SDK | `ANTHROPIC_AUTH_TOKEN` | The key, replacing the token |
| Anthropic SDK | Passed when the client is built | The token alone |
| Other clients | Varies | Possibly both |

## When both credentials arrive

The Claude API authenticates the request with the key. The token's restriction to a single customer therefore doesn't apply to that request. One exception exists: on the Models endpoints, a request with both credentials can be refused.

## Choosing

Unsetting `ANTHROPIC_API_KEY` wherever a customer's token is in use is the baseline for every row. Where the key might still reach the process, an SDK client that is built with the token is the choice that keeps the key off the request.

Any process that the key might reach should also guard each request with these three items:

1. The `anthropic-user-profile-id` header, which names the customer's user profile.
2. `billing_policy` with `bill_to: "user_profile"`.
3. The `user-profiles-billing-2026-10-01` beta header.

A guarded request that is sent with the key either fails or is billed to the customer that the header identifies.